Claude Opus 5 runs adaptive thinking when a Claude API request leaves out `thinking`; sending `{"type": "adaptive"}` is equivalent. Opus 4.7 and Opus 4.8 treated the same omission as no thinking, so migrated code changes behavior without an edit to that parameter. Opus 5 stops thinking only when told to, and only at effort `high` or lower. Pairing the disabled setting with `xhigh` or `max` returns a 400. The Python SDK arguments for a valid no-thinking request look like this:

```python
thinking={"type": "disabled"},
output_config={"effort": "high"},
```